**Pre-flight checklist before a paid preserved-thinking replay**

Use this list before replaying captured Claude API requests with `drop_block_probe.py`, the script that resends a capture and reports thinking blocks that fail the preserved-thinking check. That check compares a `thinking` block's `signature` with the `system` prompt, `tools` and messages sent ahead of it. Replays are billed, and a poor capture wastes the spend.

1. **Count the thinking.** Look at the captured assistant turns and count their `thinking` blocks. A dry run sends nothing and prints how many blocks the probe will replay:

```text
python3 drop_block_probe.py captures/ --dry-run
```

2. **Read the model ids.** The probe prints the model ids in the capture. They must match the target model, for example Claude Fable 5.2. A block produced by a model without preserved thinking holds no conversation record, so replaying it can never reveal a prefix break.

3. **Explain any empty requests.** Three causes are common. The opening request of a conversation has no earlier thinking to send. A model with adaptive thinking can answer a brief turn without a thinking block. A harness that removes thinking before sending leaves the check with nothing to inspect.

4. **Recapture if the count is thin.** For a capture built to test the harness, use tasks that need reasoning, or raise `output_config.effort` (`"max"` on Claude Fable 5.2) while capturing. Leave every other part of the request exactly as production sends it.

5. **Repeat the check on every run.** The probe warns when the highest replayed-thinking count in a conversation is zero. Look at that number before the break count, because a capture that never replays thinking earns a perfect score that proves nothing.